Both AWS variables are set, the CLI is up to date, and still a developer on a car-rental FAQ bot sees a different credential winning. Her shell has accumulated settings from earlier experiments.

For Claude Platform on AWS (`ant` 1.42.0 or later, newer for `ant apply`), `AWS_REGION` and `ANTHROPIC_AWS_WORKSPACE_ID` rank below several other credentials. To make AWS the active one, she unsets `ANTHROPIC_API_KEY`, `ANTHROPIC_AUTH_TOKEN` and `ANTHROPIC_PROFILE`, leaves `--profile` off her commands, and keeps Workload Identity Federation variables out of the environment. `ANTHROPIC_GOOGLE_CLOUD_PROJECT`, `ANTHROPIC_GOOGLE_CLOUD_WORKSPACE_ID` and `ANTHROPIC_GOOGLE_CLOUD_LOCATION` must not be set either. Any one of these outranks the AWS settings.

```sh
unset ANTHROPIC_API_KEY ANTHROPIC_AUTH_TOKEN ANTHROPIC_PROFILE
unset ANTHROPIC_GOOGLE_CLOUD_PROJECT ANTHROPIC_GOOGLE_CLOUD_WORKSPACE_ID ANTHROPIC_GOOGLE_CLOUD_LOCATION
ant auth status
```

The last command lets her verify that AWS is now the active credential.